**For a demo, I need to interrupt a Managed Agents session at a repeatable moment instead of after a random `setTimeout`. Which event makes a good trigger?**

Use `span.model_request_start`. The Claude Managed Agents TypeScript reference example `interrupt.ts` sends `user.interrupt` the moment it sees that event, drains the stream to idle, and then verifies via `sessions.retrieve()`. A sketch of the same sequence, with a flag so the interrupt is sent once:

```ts
let sent = false
for await (const event of stream) {
  if (event.type === 'span.model_request_start' && !sent) {
    sent = true
    await client.beta.sessions.events.send(session.id, {
      events: [{ type: 'user.interrupt' }],
    })
  }
  if (event.type === 'session.status_terminated') break
  if (event.type === 'session.status_idle' && event.stop_reason.type !== 'requires_action') break
}
// then verify via sessions.retrieve()
```

The trigger is fixed, but the session still continues to a safe boundary before idling.